# How to Approach a Reconciliation with DualEntry in Claude

Reconciliation means checking bank activity against the ledger. The DualEntry plugin for Claude supports this work by letting users review bank-match suggestions, which its marketplace listing presents as a way to speed up reconciliation. The sequence below is one illustrative way to order the job, pairing each step with the tools whose names fit it.

**Before starting.** The plugin can access and create financial records across the ledger, according to its listing, and the user's existing DualEntry role and permissions govern that access.

1. **Survey the bank side.** The banking tools include `get_bank_match_status_counts`, `list_bank_transactions` and `get_bank_transaction`.
2. **Review proposed matches.** The tool named for suggestions is `list_bank_match_suggestions`.
3. **Check the ledger side.** Any transaction can be looked up by number, and `get_record_by_number` is among the record tools. The same group holds `search_records`, `get_record_detail` and `get_related_records`.
4. **Identify the other party.** The plugin can fuzzy-match customers, vendors and accounts, which means finding close rather than only exact matches. The entity tools are `search_entities` and `save_entity`, and `list_companies` also appears in the tool list.
5. **Trace the history.** Audit trails can be followed through the plugin, and the record tools include `get_record_history`.
6. **Record the outcome.** The banking group's creation tool is `create_bank_match`, and the record group includes `save_record`.